# How to build and run a tool with the Anthropic TypeScript SDK

The SDK's tool helpers create runnable tools: definitions that carry their own `run` function and are invoked automatically by the beta method `anthropic.beta.messages.toolRunner()`. Helpers exist for JSON Schema, Zod and Standard Schema validation. These steps use Zod.

**1. Define the tool.** Import `betaZodTool` from `@anthropic-ai/sdk/helpers/beta/zod` and `z` from `zod/v4`.

```ts
import Anthropic from '@anthropic-ai/sdk';
import { betaZodTool } from '@anthropic-ai/sdk/helpers/beta/zod';
import { z } from 'zod/v4';

const anthropic = new Anthropic();

const weatherTool = betaZodTool({
  name: 'get_weather',
  inputSchema: z.object({ location: z.string() }),
  description: 'Get the current weather in a given location',
  run: (input) => `The weather in ${input.location} is foggy and 60°F`,
});
```

**2. Await the final message.** This is enough when only the answer matters.

```ts
const finalMessage = await anthropic.beta.messages.toolRunner({
  model: 'claude-sonnet-5-6',
  max_tokens: 1000,
  messages: [{ role: 'user', content: 'What is the weather in San Francisco?' }],
  tools: [weatherTool],
});
console.log(finalMessage.content);
```

**3. Iterate to see intermediate messages.** Called without `await`, the method gives you a `BetaToolRunner`. Loop over it to process each message or steer the conversation, then await it for the final result.

```ts
const runner = anthropic.beta.messages.toolRunner({
  model: 'claude-sonnet-5-6',
  max_tokens: 1000,
  messages: [{ role: 'user', content: 'What is the weather in San Francisco?' }],
  tools: [weatherTool],
});

for await (const message of runner) {
  console.log(message);
}
console.log(await runner);
```

**4. Add streaming.** With `stream: true` in the params, each item the runner yields is a `BetaMessageStream`. Read its events with `for await (const event of messageStream)` and its complete message with `await messageStream.finalMessage()`.